# Briefing: IT general controls in the audit-support skill

**Subject.** The audit-support skill, part of the finance plugin in Anthropic's knowledge-work-plugins repository, supports SOX 404 control testing. It describes IT general controls (ITGCs) as controls over the IT environment that support the reliable functioning of application controls and automated processes. The skill sorts them into three groups.

**Access controls.** Six controls belong here.
- Provisioning means that new access requests require approval.
- De-provisioning means that terminated users are removed in a timely way.
- Privileged access management restricts and monitors admin and superuser access.
- Periodic access reviews recertify user access on a defined schedule.
- Password policies address complexity, rotation and lockout.
- Segregation of duties enforcement prevents conflicting access.

**Change management.** The skill names five controls.
- Change requests are documented and approved before implementation.
- Changes are tested in a non-production environment before promotion.
- Development and production environments are kept separate.
- Emergency changes follow procedures under which they are documented and approved post-implementation.
- Changes receive review and post-implementation validation.

**IT operations.** Another five controls make up this group.
- Batch jobs are monitored and their exceptions handled.
- Backup and recovery procedures provide regular backups and tested restores.
- System availability and performance are monitored.
- Incident management and escalation procedures are in place.
- Disaster recovery is planned and tested.

**Caveat.** The skill assists with SOX compliance workflows and, by its own statement, gives no audit or legal advice. Qualified financial professionals should review any workpaper or assessment produced with it.